Daniel manages hiring assessments at a brokerage and wonders whether the test he gives new recruits could also measure an AI model. He wants an example of how to run such a trial fairly.

Global trading firm Optiver does this, as Anthropic's article "How to evaluate new models" reports. Among other evals, Optiver tests new models on the exam it gives trading interns. The exam has 88 questions covering market mechanics, derivatives pricing, and risk and hedging. Optiver gave each model the full exam five times at each effort level, from low to extra-high, without tools. Effort level is the setting that determines how much a model reasons, checks, and explores before it answers. Daniel could copy the procedure: use the whole exam, repeat it at every effort level, and keep the conditions the same for each model.